**A note to a new teammate: extending our contract checklist to signature photos**

Welcome aboard. Your first ticket touches the script that runs a checklist against a contract with `claude-opus-5-6`. It uses Claude's Files API through the Anthropic Python SDK (0.124.0 or later, no beta header). We cannot run it on Amazon Bedrock or Google Vertex AI, where that API is not available.

We chose the Files API because the checklist has many items and only one document. The PDF goes up a single time, and each request afterwards points at it by `file_id`. In outline:

```python
import anthropic

client = anthropic.Anthropic()
uploaded = client.files.upload(
    file=("contract.pdf", open("contract.pdf", "rb"), "application/pdf"),
)

questions = ["Is there a late-payment fee?", "Which notice period applies?"]
for question in questions:
    response = client.messages.create(
        model="claude-opus-5-6",
        max_tokens=16000,
        messages=[{"role": "user", "content": [
            {"type": "text", "text": question},
            {"type": "document", "source": {"type": "file", "file_id": uploaded.id}},
        ]}],
    )

client.files.delete(uploaded.id)
```

Each checklist item gets its own `messages.create` call with one user message, and the delete at the bottom cleans up.

Your task is to add a request about a photo of the signature page. Once the photo is uploaded and the result is in `image_file`, the user message's `content` looks like this:

```python
[
    {"type": "text", "text": "What's in this image?"},
    {"type": "image", "source": {"type": "file", "file_id": image_file.id}},
]
```

Compare it with the contract block. The outer `type` changes from `"document"`, which covers PDFs and text documents, to `"image"`. Leave the `type` inside `source` as `"file"`, because that value goes with `file_id` for both kinds of block. Please add a matching delete for the photo as well.